`cleanupPeriodDays` is the Claude Code setting that determines how old session transcripts and other application data must be before the retention cleanup sweep deletes them. When managed settings set it, the managed value pins the retention period. Claude Code then runs the sweep even if a settings file in a lower-priority scope is broken or invalid. Each run of the sweep is logged as the `claude_code.retention_sweep` OpenTelemetry event in Claude Code v2.1.227 or later.